A role-play language coach on Claude Sonnet 5.5 inserts instructions mid-conversation as `system` messages inside `messages`. When a turn is declined, the developer's code resends the conversation to Claude Sonnet 5, which is Claude Sonnet 5.5's only permitted fallback model.

The history can't be sent as it stands, because Claude Sonnet 5 doesn't support `system` messages in `messages`. His own retry on the Claude API needs three things:

1. Leave those `system` messages out of the request to Claude Sonnet 5.
2. Send no credit token, which means this retry doesn't redeem fallback credit.
3. Keep the `system` messages in his stored history.

In practice he builds a filtered copy of `messages` for the retry and leaves the saved conversation intact.